An energy utility still runs an old certificate script whose default hash is weaker than SHA-256. A developer plans to use it for both certificates that Claude's connection to the outage-map tools needs: the signing root and the certificate that the root issues.

That default has to change in both places. An MCP tunnel in Claude Enterprise requires a signature of SHA-256 or stronger on the certificate authority (CA) certificate. The same minimum applies to a server certificate when the organization issues it. Updating the step that creates the root and forgetting the step that signs `tls.crt` would leave the server certificate out of line.

The developer should set SHA-256 or a stronger hash in both steps and then read the signature algorithm on each finished certificate. An upload that succeeds doesn't prove that the CA meets all of the requirements, so the direct check is needed.